"How sure is this thing, and can I treat what it says as a lawyer's opinion?" Mei-Ling, who manages a dental office, asks this after an automated review of an equipment contract comes back with several flagged clauses.

The marketplace listing for the LegalZoom plugin for Claude speaks to both halves of her question. According to the listing, all AI-generated analysis from the plugin includes confidence scores and clear disclaimers that it does not constitute legal advice. The confidence scores address how sure the analysis is, and the disclaimers tell her that it is not to be taken as legal advice. For flagged issues, the plugin offers a separate route: the attorney-assist skill schedules a consultation with a licensed attorney, provided she has a LegalZoom Business Attorney Plan.